Whether a commit created in a `checkout` or `post-session` hook carries the session's signature depends on one runner flag. In Claude Code self-hosted environments (Team and Enterprise, public beta) on v2.1.280 or later, omitting it leaves `commit.gpgsign` and `tag.gpgsign` at `false`, while passing it signs hook commits as the session. Before v2.1.280, when the runner fixed no git settings for hooks, the same flag made a hook's commit fail unless it passed `-c commit.gpgsign=false`. That flag is `--configure-git`.